An eval often records several numbers at once, such as accuracy, `cost_usd` and `latency_s`, yet a hill-climb on a Claude-powered app aims at one primary target. What happens to the rest? Each is allowed to move within noise and is not allowed to get worse beyond it, and the loop does not work at making it better. If the aim is a higher accuracy score, cost and latency fall under this rule. Recorded metrics held to that must-not-regress standard are called guardrails.